Two kinds of waiting fill the day of a catering company's planning agent. Sometimes it waits on its own script or on a call that the server runs, and sometimes it waits for a chef to approve a menu change. The company's developer assumed that both waits were free.

Only one can be. In a Claude Managed Agents session with async tools (beta, header `managed-agents-2026-04-01`), where the agent makes tool calls from short scripts that it writes, session runtime accrues while the session is `running`. That includes time in which the agent only waits for a script or for a call that the server runs. The chef's approval is different: a call that waits on the client accrues no runtime once nothing else runs and the session is idle. The condition matters, because other work keeps the session `running` and runtime accrues during the wait.